A construction company's lawyer learns that factual material prepared for a lawsuit may have lost its protection. Her worry is whether her opinions about the case are now exposed along with it.

The privilege-log-review skill, found in the litigation-legal plugin of Anthropic's claude-for-legal repository, addresses this under work-product waiver, which it describes as narrower than attorney-client waiver. It notes that courts typically distinguish two kinds of work product. Opinion work product receives stronger protection; fact work product is the other category. Waiver of fact work product does not automatically waive opinion work product.

The words "typically" and "automatically" matter here, since the skill does not promise that opinion material survives in every court. It tells Claude to confirm the forum's waiver doctrine before recommending production and to keep `[UNCERTAIN]` flags on waiver calls until counsel confirms.